Creating agents and vaults is open by default to every caller who holds a role on a self-hosted Claude Managed Agents server, which means such a caller can pick the scope when workload authorization grants (beta, per-agent OAuth access tokens) are in use. The limits therefore come from the authorization server that protects the MCP server. If one of its rules covers more than a single agent, other agents get in through it.